A privacy policy that covers Sign-In Data is mandatory for any developer offering Sign in with Claude, which is in beta. Section 2 of Anthropic's Linked Identity Terms requires you to maintain this policy, and Sign-In Data means details such as the user's name and email address. The policy also has a fixed place in the sign-up order: the app presents it, together with the developer's own terms, before it creates an account for the person signing in.